Nothing has been created yet for a ferry operator's timetable assistant, and its developer wants the install script to make the tunnel. A coworker keeps telling him to "flip the switch on the creation screen," but he never plans to open that screen.

Both of them have a point, because MCP tunnels on Claude Platform (research preview) offer two places to set up the federation rule that lets the setup component authenticate through Workload Identity Federation. Someone who creates the tunnel by hand in the Claude Console turns on **Set up programmatic access** while creating it. Someone who lets the setup component create the tunnel, as this developer does, makes the rule directly on the Workload identity page of the Claude Console, at `platform.claude.com/keys/workload-identity`. Either way, he records the rule ID (`fdrl_...`) and his organization ID for the Docker Compose deployment.